A response like `{"id": "sesn_abc123", ...}` comes back when a Claude Managed Agents session has been started under the `managed-agents-2026-04-01` beta. To get one with cURL, a developer sends a JSON body with `agent`, `environment_id` and `async_tools`, and passes the shared header flags from a bash array, here named `HEADERS`. The agent has to exist first. The request is a `POST` to `/v1/sessions`.

```bash
HEADERS=(
  -H "Content-Type: application/json"
  -H "x-api-key: $ANTHROPIC_API_KEY"
  -H "anthropic-version: 2026-10-21"
  -H "anthropic-beta: managed-agents-2026-04-01"
)

curl -X POST https://api.anthropic.com/v1/sessions "${HEADERS[@]}" \
  -d '{"agent": {"type": "agent", "id": "agent_abc123", "version": 1}, "environment_id": "env_abc123", "async_tools": {"type": "enabled"}}'
# -> { "id": "sesn_abc123", ... }
```